**Q: I've shipped native Windows code for years. My guess is that a plain Win32 app will render Zoom video faster than WinForms or WPF. Correct?**

That matches the guidance in the `video-sdk/windows` skill of the partner-built Zoom plugin for Claude. Comparing Win32, WinForms and WPF integrations of the Zoom Video SDK for Windows, it gives Win32 the best performance. A Win32 app uses the SDK directly with the Canvas API, in which the SDK renders to an HWND (window handle). The skill's WinForms and WPF approaches instead go through a C++/CLI wrapper and the Raw Data Pipe, converting YUV frames to bitmaps. All three options are covered in `examples/dotnet-winforms/README.md`.